Argo CD's automated sync deploys each edit immediately, so it is switched off before a wrong Claude Enterprise MCP tunnel domain or ID is edited. It is re-enabled in the final step, after the credential cleanup. One other setting follows the same pattern: you note its value, hold it at `false` during the fix, and restore it at the end. That setting is `setup.skip`. Research preview tunnels follow these steps only from release 3.0.0.